**I'm new to browser automation with Claude. Is there a way to get a page's structure as text, so that elements can be clicked without guessing pixel positions?**

The `read_page` tool does this. It belongs to the browser toolset in the Claude Messages API, and its input type is `BrowserReadPageInput`. It returns a structured accessibility tree of the page. If the `ref` input is given, the tree covers only the subtree rooted at that element.

Elements in the output carry references such as [ref_7], and later actions can use these as their targets in place of a viewport coordinate. A reference is scoped to the tab that produced it and goes stale after navigation or a major re-render.